Adam Ward's Monday sales digest, built with Claude Code at Anthropic, is archived in full after each send, so Ward can pull up exactly what any seller received on any date. Managers see their whole team's recommendations in a single roll-up. In his August 24, 2026 article, Ward said he still reads what goes out, though the system no longer waits for his approval.